The write-up for engineering is finished, but Chloe, a customer success manager at a webinar company, still has loose ends. The developers have not seen it, the customer has heard nothing today, and she is likely to forget to check back.

The last step of the customer-escalation skill in Anthropic's customer-support plugin deals with those. After generating the escalation brief, the skill tells Claude to offer next steps: posting the brief in a chat channel for the target team, updating the customer with an interim response, setting a follow-up reminder, or drafting a customer-facing update with the current status. They are phrased as questions, such as "Should I update the customer with an interim response?" and "Want me to set a follow-up reminder to check on this?" Chloe answers with the ones she wants.